**Where do tool settings go on a Claude Managed Agents agent? I want one policy for everything, plus a couple of per-tool tweaks. Ruby.**

Both live in a single entry of the agent's `tools` array, with type `agent_toolset_20260401`, which is the agent toolset. Put the shared settings, such as the permission policy, in `default_config`. Put per-tool settings in `configs`, an array of hashes that each identify a tool by `name`.

```ruby
tools: [
  {
    type: "agent_toolset_20260401",
    default_config: {permission_policy: {type: "auto"}},
    configs: [
      {name: "web_fetch", enabled: false},
      {name: "web_search", enabled: false}
    ]
  }
]
```

Pass this to `client.beta.agents.create` in the Ruby SDK. Here the default policy is `auto`, under which a call can pause for your approval, and two entries switch off the web tools.